"Building AI agents for the enterprise" is an article that Anthropic published on April 30, 2026. It introduces a guide with two subjects. The first is how leading organizations are using AI agents to transform their work. The second is how the product Claude Cowork brings those agent capabilities to every team. The article serves as the announcement and summary of that guide.